Rolling out a feature to the teams that are ready, instead of to an entire organization in one step, is now an option for two Claude Code capabilities on Enterprise accounts. Anthropic says in its claude.com changelog that organizations can take this staged approach with cloud sessions and with Remote Control. What makes it work is that both capabilities are permissions in Claude's Enterprise custom roles.